**When the answer space is small enough to grade with code**

Some Claude-powered applications return a number, one label out of a closed set, structured data or a pass/fail. With outputs this constrained, an eval can test the answer itself without depending on wording: compare for an exact match, look for a substring, validate JSON against a schema, compile the code, or run a test. This free, deterministic method is the programmatic check. Open prose breaks it, because many different phrasings are valid, so those outputs go to a model acting as judge.